During a late-night test, Aiko ran a script that sent her museum's visitor guide to Anthropic for storage. The terminal printed a string that looked like `file_011CNha8iCJcU1wXNR6q4V8w`. She was about to close the window without noting it, unsure whether it mattered.

It does matter. That string is the file ID returned by the Files API, the part of the Claude API that stores files. When a file is uploaded, Anthropic stores it and returns this ID. Her app sends the ID in every later request about the visitor guide, in place of the guide itself, so she should keep the ID on her server.

With the Anthropic Python SDK, the ID is the `id` attribute of what `client.files.upload()` returns. If she names the result `uploaded`, then `file_id = uploaded.id` gives her the value to save.